**64 KB: the point at which a skill stops loading**

Going over 64 KB in the opening block of a file keeps that file from loading in Claude Code, a rule introduced with version 2.1.340. It covers skills, commands and agents supplied by a project or plugin. Running `/status` identifies which file is responsible. The block being measured is the file's frontmatter.